**Do advisor consultations in Claude Managed Agents have their own event types? I'm seeing an agent called `anthropic.advisor` that I never defined.**

They have no separate set of thread events. In Claude Managed Agents (beta), an advisor consultation emits the same thread events as other session threads, and it does so under the reserved name `anthropic.advisor`. That explains the unfamiliar agent.

The name turns up in two fields. On thread lifecycle events, such as `session.thread_created`, it is the value of `agent_name`. On the delivery of the advice, it is the value of `from_agent_name`. To separate advisor activity from subagent activity on the primary thread (the session-level event stream), compare those fields with `anthropic.advisor`. Expect a termination event too, since an advisor thread terminates when its consultation ends.